**Some of our developers want to pick up a Claude Code session from their phone. How do I see whether that's permitted, and whether new devices get checked?**

Two booleans from the Compliance API's GET `/v1/compliance/organizations/{organization_id}/settings` endpoint cover this. `claude_code_remote_control_enabled`, the admin setting "Remote Control", reports whether members can use claude.ai or the Claude mobile app to continue Claude Code sessions that run on their computer.

The device check is `claude_code_trusted_devices_required`, labeled "Require trusted devices". When it is true, members must verify each new device before that device can connect remotely to Claude on their computer. Both values show the enforced organization state, without limits from an individual member's role.